Midway through a session, a text adventure game rewrites its instructions to reflect the player's inventory, adds abilities as tools, and squeezes early scenes into a recap. On Claude Fable 5.2, later turns start returning 400 errors.

Each of those moves changes content that comes before existing thinking blocks, the blocks holding the model's reasoning. On Claude Fable 5.2, editing earlier messages, rebuilding `system` or `tools`, or compacting on the client between requests invalidates the thinking blocks after the changed content. A later request that sends one back gets a 400 error. With `prefix_mismatch_behavior` set to `"drop_block"`, the API drops the block instead.

`"error"` is the default, and `"drop_block"` is a stopgap because dropping blocks can raise output tokens. The lasting fix is to freeze `system` and `tools` at session start, make mid-session changes with `role: "system"` messages on platforms that offer them, and trim context on the server.